An educator who has finished writing a context document about their values, role, students and goals can see how it relates to the AI Fluency Framework by skimming it once more. Along the way they mark which values, concerns or goals correspond to Delegation, Description, Discernment or Diligence. Claude Academy's AI Fluency for K-12 Educators course calls this tagging the document to the 4Ds, and it closes the context document exercise.